A drone-mapping company is drafting the list of network addresses allowed to call Claude and has written down only its web servers. A review of how its Claude Managed Agents (beta) sessions run shows the gaps. With IP allowlisting (beta, and for Managed Agents available only on the first-party Claude API), covered endpoints reject unlisted addresses, and three groups are easy to miss:

- **Servers that send tool results or approvals.** Without them, sessions waiting for a result or approval stay paused.
- **Self-hosted sandbox workers, and the sandboxes they launch.** Without them, sessions can stay queued or stop making progress.
- **People and scripts that stop an agent.** Without them, nobody at those addresses can interrupt a session, so it keeps running.

An organization admin should add all three groups, along with every other network in use, before saving the allowlist.